**Who decides how project work is split up**

When you send a stream of tasks to a Claude Code project (public beta), something has to choose which requests get their own worker session, called a thread, and follow each one afterward. Claude does this from a single long-running session, working from the reports that threads send back and without seeing each individual step they perform. That role is named the Project coordinator, and the session where it happens is the project conversation. Together with the threads it starts, that conversation makes up the whole project.